**Return values and error handling of `evaluate_retrieval` (Claude Cookbook RAG guide)**

`evaluate_retrieval` in the Claude Cookbook guide "Retrieval augmented generation" is a Python function that returns seven values: average precision, average recall, average Mean Reciprocal Rank (MRR), F1, and then the per-query lists of precisions, recalls and MRR scores. When the retrieval function raises an exception for a question, the error is logged and the loop moves on, so that question is left out of the lists and the averages.

```python
    except Exception as e:
        logging.error(f"Error in retrieval function: {e}")
        continue
...
return avg_precision, avg_recall, avg_mrr, f1, precisions, recalls, mrrs
```